Two weeks after building a lead-research agent on Claude Managed Agents, a recruiting-agency founder has lost track of what he set up and wants a status check. The anthropics/launch-your-agent repository has a companion Claude Code skill for this, `/wrap-up`, stored in `.claude/skills/wrap-up/`. It owns the close-out and status check for a built agent: it refreshes the overview page, recaps the primitives (the platform building blocks in use), shows the run log, offers tailored extensions and runs a hygiene sweep. It reuses the main skill's reference files through `../launch-your-agent/references/`. He can type `/wrap-up` at any later time. During a build it also runs without being asked for, because Phase 4 of launch-your-agent finalizes NEXT-DIRECTIONS, the plan of later versions, and then invokes `/wrap-up`.